**Q: We're on a Claude Team plan, and I'd like some say over which GitHub accounts get connected to our Claude organization for Claude Code on the web. Is there any admin control for that, or can anyone link whatever they want?**

There is a control for it. On December 1, 2026, Anthropic announced that in Claude Code on the web, Owners on Team and Enterprise plans can choose which GitHub organizations and personal accounts can be linked to their Claude organization. Once an Owner has made that choice, only the accounts the Owner allows get linked for Claude Code on the web. The control covers both kinds of GitHub account, organizations and personal accounts, and the decision belongs to the Owner role on a Team or Enterprise plan.